**If the skill already has the dashboard URL, it can just publish straight to it, right?**

No, a read has to come first. To update an existing live dashboard, Claude for Manufacturing skills call the `Artifact` action `read` with the dashboard's URL, and then publish with that same `url`. According to the plugin's `live-dashboard.md`, a publish made without the prior read is refused. This two-step sequence applies to runs after the first one, when the Operations Command Center or the Quality Register already exists and is being updated in place.